**Why crash reports can stop while essential telemetry is allowed**

Claude Desktop may send Anthropic no crash reports although **Block essential telemetry** is off. In that state, performance timings and error stack traces continue to leave the device, and administrators who need support gather logs from the affected machines on their own. The silence begins only at the first launch after the device has trimmed its saved configuration, so an open app goes on reporting crashes until relaunched. One cause, on version 2.7032.0 or later, is the Enterprise Admin Console switch **Keep only your organization ID and restrictions on disk**.